Anthropic's worked example of refusals and fallback pricing compares two versions of one event. Claude Opus 5.5 declines a request of 20,000 uncached input tokens before any output, and Claude Opus 4.8 answers in 1,000 tokens, with the input assumed to count the same on both models. The retry costs $0.125 USD in both versions ($0.10 input, $0.025 output). An unbilled refusal leaves the total there. A billed refusal adds $0.08, for a total of $0.205.